**`null` is beta-dependent in server-side fallback**

`null` as the `speed` of a fallback entry has two readings in Claude API server-side fallback, the feature that retries a refused request on another model.

| Beta | Effect of `speed: null` |
| --- | --- |
| `server-side-fallback-2026-07-01` | The attempt runs at standard speed |
| `server-side-fallback-2026-06-01` | Counts as `speed` not set |

Under the second reading, an attempt for a request with `speed: "fast"` runs fast where fast mode is available on the model and its rate limit has room, and standard otherwise.